**Is sending the image once and asking my question the best way to use Claude Fable 5.1 for busy graphs?**

*That's how I've always done vision requests: one picture, one prompt, one answer. These graphs have lots of series and tiny labels.*

For complex visual inputs like dense charts, a single look isn't where Claude Fable 5.1 performs best. The model does its strongest work when it can iterate: analyze the image, crop into a part of it, and visually verify what it sees. That requires tools. The full benefit comes from running the model as an agent with a container holding the raw images or videos plus basic image-processing libraries such as PIL and OpenCV. Where a container is too much overhead, a cropping tool alone helps too.